**Going through Messages API responses we saved in September 2026, some have a `diagnostics` key and some don't, and we never sent that object. What explains the mix?**

The field, which belongs to cache diagnostics on the Claude API, changed twice that month for requests without a `diagnostics` object:

- Before September 18, 2026, the response omitted the field.
- From September 18, 2026, it was always included if the request sent the `cache-diagnosis-2026-04-07` beta header.
- From September 23, 2026, every `POST /v1/messages` response included it.

Wherever the key shows up in your saved responses, its value should be `null`, which is what the API returns when the request did not include the `diagnostics` object.